The Text-to-SQL with Claude cookbook lives in Anthropic's claude-cookbooks GitHub repository under `capabilities/text_to_sql`. It teaches how to generate complex SQL queries from natural language, using prompting techniques, self-improvement and RAG (retrieval-augmented generation). Its contents are the main tutorial notebook `guide.ipynb`, a `data/` folder holding data files for examples and testing, and an `evaluation/` folder of evaluation scripts that use Promptfoo.